**New to self-hosted Claude Managed Agents here. Does the private key that signs agent tokens have to sit on disk, or can it live in our secret manager?**

Either works. For a file, set `agent_identity.key_file` (`CMA_AGENT_IDENTITY__KEY_FILE`) to the path of the PEM private key. For a secret manager, store the PEM private key as a secret and give its name in `agent_identity.key_secret` (`CMA_AGENT_IDENTITY__KEY_SECRET`).

Watch the name format in the second case. `secret_store.prefix` is the string that begins the name of every secret the server creates, and you leave it out when you write `key_secret`.

The self-hosted server takes exactly one signing key location, so don't set both. A third choice, `kms_key`, points to a key held in a key management service instead.